Suppose a user supplies a second CSV while a Claude Managed Agents session (beta) is still open. A Go program can hand it over without starting a new session: it uploads the file, takes the ID from the upload, and attaches that ID to the existing session. The Anthropic Go SDK method for the last step is `client.Beta.Sessions.Resources.Add`.

```go
// csvFile is an open *os.File
file, err := client.Beta.Files.Upload(ctx, anthropic.BetaFileUploadParams{File: csvFile})
if err != nil {
    panic(err)
}

_, err = client.Beta.Sessions.Resources.Add(ctx, session.ID, anthropic.BetaSessionResourceAddParams{
    BetaManagedAgentsFileResourceParams: anthropic.BetaManagedAgentsFileResourceParams{
        FileID: file.ID,
    },
})
if err != nil {
    panic(err)
}
```